If an application builds its list of backup models at runtime and the result happens to contain zero models, refused Claude requests stop being retried. In Claude Platform's beta client-side fallback feature, the SDK middleware is disabled whenever its fallback list is empty. Checking the list's contents is therefore one step when retries never happen, alongside confirming that calls go through the beta Messages method.